**Q: I'm rolling out Entra broker sign-in for our LLM gateway in Claude Desktop on 3P. Turning on the browser fallback from day one seems like the safe way to pilot it, right?**

Do it in the other order. Test brokered sign-in with `browserFallback` off first, and only afterwards consider turning it on. The broker is the operating system's native Microsoft sign-in component: Web Account Manager on Windows, and Intune Company Portal with the Microsoft Enterprise SSO plug-in on macOS. When `"browserFallback": true` is in your `inferenceGatewayOidc` object (or `inferenceIdpOidc` for Amazon Bedrock), Claude Desktop 19.28495.1 or later moves to the browser if the broker reports a fault. A sign-in that falls back this way hides the broker fault, which is the very problem that your pilot is meant to expose.